A bookkeeper at a wholesale bakery gets supplier invoices in many layouts and wants the same fields out of each one in a consistent shape. For the flour supplier he knows exactly which fields he needs. For a new packaging vendor he is unsure how to define them.

Unstructured Transform, a plugin in the Claude marketplace, handles both cases. It can extract structured JSON from a document against a schema, a definition of the fields to pull, that the user provides. It can also draft that schema for the user. For the flour invoices, the bookkeeper supplies his own schema. For the packaging vendor, he has the plugin draft one. The plugin's tool list includes `start_extraction_job` and `suggest_extraction_schema_for_file`.